A toolmaker notices a stray body in his design that nobody asked for. Soon after, even requests that only look at the model start failing with the message "cannot modify."

The Claude for Manufacturing plugin's CAD adapter reference describes exactly these symptoms on the live Fusion connector. The Fusion add-in can retain an earlier script and append it to every later call until Fusion restarts. On a write, the leftover script produces geometry nobody requested; on a read-only call, it causes the "cannot modify" failure. According to the reference, nothing can be done about it from the script side, so rewriting or resending the call will not clear it. The instruction to Claude is to stop and ask the user to restart Fusion. The toolmaker's part is to restart the application.